**Q: First MCP app here. What do I install, and which files do I need for a basic picker?**

The minimal picker scaffold in the `build-mcp-app` skill (from the `mcp-server-dev` plugin) starts with four packages:

```bash
npm install @modelcontextprotocol/sdk @modelcontextprotocol/ext-apps zod express
```

It has two files. The server lives in `src/server.ts` and makes two registrations: `registerAppTool` registers the tool, `pick_contact`, and `registerAppResource` registers the `ui://` resource that serves the HTML, `ui://widgets/picker.html`. Both functions are imported from `@modelcontextprotocol/ext-apps/server`. The second file is the widget itself, the interactive component shown in the chat, and it lives in `widgets/picker.html`.